**One locally computed sum, two places it appears**

On a device running Claude Desktop on third-party (3P) with no status line configured, the built-in "Session cost (estimate)" line above the message box displays a total that the app adds up itself, on that device. The total applies to Claude tab sessions, Code tab sessions, and Code sessions that run over SSH. If an organization installs a status line program to print its own text there, that program receives the identical sum in its JSON input while `inferenceModelPricingEnabled` is on and the session has an estimate. The field that carries it is `cost.total_cost_usd`.